**Q: Once growth-pulse has shown me the numbers, how does it wrap up? I'd hate to get a long menu of other things to run.**

The menu is capped at three. The growth-pulse skill in Anthropic's Small Business plugin has Claude close with what the pulse found in one line, then the single most relevant next step and at most two others nearby. If the recommended actions point at content or promotion, "what should I promote" runs `content-strategy`. If the funnel is the problem, "fill my funnel" runs `/grow-pipeline`. For the finance-side twin of the growth report, "how's the business doing" runs `business-pulse`. An offer that the owner declined during that session is never to be repeated.